# Decision guide: should you enable advisor-side caching?

With the Claude API's advisor tool (beta), an executor model may consult an advisor model several times in a conversation. The advisor reads the transcript at each call. Advisor-side prompt caching can reduce the cost of those repeated reads, and it is enabled in the tool definition:

```json
{"type": "advisor_20260301", "name": "advisor", "model": "claude-opus-5-6", "caching": {"type": "ephemeral", "ttl": "5m"}}
```

**Why it works.** Each advisor prompt equals the previous one with a single new segment added at the end, so the prefix stays stable. Every call writes a cache entry. The following call reads up to that point and pays only for the new part.

**How many advisor calls do you expect per conversation?**

| Expected calls | Choice | Reason |
| --- | --- | --- |
| Two or fewer | Leave it off | The write costs more than the reads save |
| About three | Break-even | Writes and savings roughly cancel |
| More than three | Turn it on | The benefit grows with further calls |

In practice, long agent loops should have it and short tasks should not.

**Can you wait and enable it once a conversation gets long?** Avoid that. Choose once for the entire conversation. A mid-conversation toggle produces misses, and it counts as a change to `tools` that can cause a 400 error on the next request.

**Do you use context editing on thinking?** Set the `clear_thinking` option `keep` to `"all"`. Any other value shifts the transcript quoted to the advisor on every turn, which defeats the cache. The penalty is higher cost, with no change in the quality of the advice.

**How do you verify it?** Inspect `usage.iterations`. From the second `advisor_message` iteration onward, `cache_read_input_tokens` should be above zero.